`recording:write` is the Zoom classic OAuth scope for viewing and managing your recordings. According to `classic-scopes.md` in the Zoom plugin of Anthropic's knowledge-work-plugins repository, its APIs delete meeting or webinar recordings, recording files and transcripts; recover meeting recordings or a single recording; get a meeting transcript; update meeting recording settings and an archived file's auto-delete status; and create recording registrants, update their status and update registration questions. The scope `recording:write:admin`, for all user recordings, lists the same APIs plus Delete a meeting's archived files.